**One question, one reply, and a lot of copying**

Priya coordinates freight at a small shipping firm. Her Python script sends Claude one message about a delayed order and prints the reply. When Claude needs tracking data, she looks it up herself, pastes it into a new message and runs the script again. Some orders take four rounds.

The limit she has hit is that a single Claude API call returns only one response. Automating the job takes an agentic workflow, the pattern in which Claude acts, looks at the result, decides what's next and keeps going.

On the Claude API, she builds this as a loop. Her code sends the message with a tracking lookup defined as a tool, runs that tool when Claude requests it, and sends the result back. It repeats while the response's stop reason is `tool_use`, and any other stop reason ends the loop.